**Ungated write connector: why is it on the build-connector gotcha list?**

The build-connector skill in Anthropic's Small Business plugin lists "a write connector with no approval gate" as a gotcha because of how long the damage can stay hidden. A write connector is one that can change data in the system of record, meaning the tool that holds the business's authoritative data. The skill's reasoning is that such a connector, left to make changes unattended, "can do damage nobody notices for weeks." The bad pattern it names is building write access simply because the owner asked for it, with no gate in place to get approval before a change goes through.